# Jitter in Claude Code's session-scoped scheduled tasks

A session-scoped scheduled task is a prompt that Claude Code re-runs on an interval, or fires once, inside a session. It is created with `/loop` or through Claude's `CronCreate` tool. Its real start time can differ from its schedule because Claude Code applies jitter, an offset that keeps many sessions from calling the API at the same moment. Recurring tasks can start late, and one-shot tasks can start early.

**Recurring tasks.** Each run is delayed by up to half the gap to the next run, and never by more than 30 minutes.

| Schedule | Start of each run |
| :- | :- |
| Every 10 minutes | 0 to 5 minutes late |
| Every 30 minutes | 0 to 15 minutes late |
| Hourly or less often, such as daily | 0 to 30 minutes late |

With equal gaps, the delay is the same number of minutes every time, including when the session is idle. With unequal gaps, such as `:00` and `:15` each hour, it can differ at each. A task on `7,37 * * * *` whose delay is 6 minutes runs at 13 and 43 past every hour. Choosing another minute shifts the run time, but a delay is still added on top.

**The five-minute exception.** `*/5 * * * *`, which `/loop 5m` creates, isn't delayed. Runs come 4 minutes 45 seconds apart, because a run exactly five minutes after the last would begin after a five-minute prompt cache had expired.

**One-shot tasks.** One set for `:00` or `:30` can fire up to 90 seconds early. Any other minute, as in `3 9 * * *`, suits a task whose timing matters.

The terminal row under the `CronCreate` call shows the due time, for example `next run 10:21 AM`, and so do the rows under a `CronList` call. These times require Claude Code v2.1.299 or later.